**Seeing the plan before thousands of listings get processed**

Before an agent fans out across a furniture store's 4,000 product listings, the shop's developer wants to read what it intends to do and say yes or no.

Claude Managed Agents (beta) lets the developer ask for that in the system prompt of an agent that uses dynamic workflows, where a workflow run is a background program running many agents in phases:

```text
Before you start a run, describe its phases and how many agents each one runs. Then wait for my go-ahead.
```

This is guidance only. There is no approval step before a workflow run starts, so nothing enforces the instruction. Permission policies don't fill the gap either, since they apply to the tools that a run's agents call, not to starting the run. To cap spend, runs included, set a session budget when creating the session. Amazon Bedrock doesn't offer the `multiagent_20261001` type that workflows require.